The conditions that a Claude API federation rule evaluates, and the account for which it mints an OAuth access token, sit in separate objects. In the beta Archive Federation Rule endpoint's example response, the account has `type` `service_account`, a `service_account_name` and a `service_account_id` such as `svac_01SDCCSbTxrXDpWc1phhtcfK`, all under `target`. The conditions are under `match`:

```json
"match": {
  "audience": "audience",
  "claims": {
    "foo": "string"
  },
  "condition": "condition",
  "subject_prefix": "subject_prefix"
}
```